Clicking through every settings page, the developer of a recipe-scaling kiosk for a culinary school looks for a switch that controls how long prompts are kept on Claude Platform on AWS. The question is what the default is and how it can be changed.

Claude Platform on AWS follows the same data retention policy as the first-party Claude API. Zero Data Retention (ZDR) is available on request: the developer contacts the organization's Anthropic account representative, who can enable it for the organization.

One caveat depends on the model. A ZDR arrangement might not apply to all of them. Covered Models, a group that includes Claude Opus 5.6, require 30-day data retention unless the organization qualifies to use them under ZDR. If the kiosk runs on Claude Opus 5.6, the same conversation with the representative should ask about qualifying.